**`skillScanningEnabled` size limit in Claude Desktop v18.35363.2**

`skillScanningEnabled` is the Claude Desktop managed configuration key for skill scanning. Release v18.35363.2 (2026-12-04) changed how much text the scan accepted: just under 1 MB, in one file or spread over several. That size holds when the `inferenceModels` key has Claude Opus 5.5 or Claude Sonnet 5.5, unless the model's entry sets `supports1m` to `false`. A model that is listed under another name needs `behavesAs`.